Page content from a browsing session is not retained by Anthropic beyond standard API handling, and the clicks and navigation happen in a browser that the developer's application operates, never on Anthropic's side. This client-side design is the detail attached to an Eligible status for zero data retention (ZDR), which is subject to restrictions for Covered Models. The feature described is the browser use tool, added to a Messages API request as `browser_toolset_20260801`.